One kind of tool or two? For a migration to Claude Opus 5.6, the answer decides whether an extra review is due. A Messages API application that uses server tools alongside client tools needs that review no matter which Opus or Sonnet model it ran on previously, including Claude Opus 5.5. The thing to review is the application's tool loop, the code that handles tool calls and their results.